A plant controller combines an ERP export with a production export, and several hundred rows come back with no partner on the other side. She wants to know whether to ignore them or worry about them. The data-consolidate skill in Anthropic's Claude for Manufacturing plugin treats such join failures as more than a nuisance to be counted. Its view is that a row left without a partner, when two datasets are joined on a key, is usually a real business problem in disguise. The skill therefore classifies every mismatch into one of eight classes: orphan record, format drift, leading-zero loss, revision suffix mismatch, case and whitespace, genuine one-sided record, date-window mismatch and duplicate key. Each class is reported separately, with counts and example rows, so the controller sees which kind of problem she has and what the affected records look like.